**`calculate(expression)` and its use of `eval()`**

`calculate(expression)` is the Python function behind the calculator tool in the Claude Cookbook recipe "Using a calculator tool with Claude" (April 3, 2024). It removes every character except digits, operators, parentheses and periods, evaluates what remains with the built-in `eval()`, and returns the result as a string. The recipe warns that running `eval` on model output is bad practice and is done only for demonstration. Production code should use a safer alternative such as `ast.literal_eval` or a math parser.

```python
import re

def calculate(expression):
    expression = re.sub(r"[^0-9+\-*/().]", "", expression)
    try:
        result = eval(expression)  # demonstration only
        return str(result)
    except (SyntaxError, ZeroDivisionError, NameError, TypeError, OverflowError):
        return "Error: Invalid expression"
```